**Briefing: what the prior-model procedure checks, and what remains untested**

Claude for Manufacturing is a reference-implementation plugin, and its file `adapt-prior-model.md` describes how Claude adapts an existing Fusion model (the prior model) into a new document for the `design-space-explore` skill and for path B of `rfq-to-quote`.

*Untested calls.* The file states that the open, save-as-new and untouched-check calls have not been run through the connector in the repository for either caller. Claude is told to say so wherever a run depends on them.

*Opening the model.* Because Fusion has no file-only path, the prior model must already be open in the desktop app, and the user is asked to open it. Scripted opening from the hub is unverified on the connector and is not to be relied on.

*Checks on the new document.* Bodies and sketches are listed twice. A copy is not empty, so the first check asks whether it lists exactly what the prior model held, name for name. Anything different is called foreign geometry and indicates that the add-in is replaying an earlier script; Claude's instruction is to stop and ask the user to restart Fusion. The second check, after the parameters are applied, allows the same names plus only what the step itself created. Foreign geometry at that stage fails the step, and both lists are recorded.

*Check on the prior model.* Step 7 reads the prior model's version number, read-only, and expects the number recorded at step 1. A changed number means stopping and telling the user immediately, with the model's name and both version numbers. Whether to restore an earlier version is the user's call, made in Fusion and never by the skill. Without this step 7 read, Claude is told not to report the prior model as untouched.